When Claude runs code, deploys apps or starts Sandboxes on Modal, the usage is billed to the Modal workspace that the user authorized at sign-in. That authorization also sets Claude's reach, since all of its activity is confined to the workspace and environments the user approved. Both the scoping and the billing rule belong to the Modal connector listed in the Claude marketplace.